A conversation that streams in both directions has been available to Python developers since version 0.0.16 of the Claude Code SDK, the library renamed the Claude Agent SDK in 0.1.0. The class introduced for this purpose is `ClaudeSDKClient`. Code that uses it has one limit to respect, dating from version 0.0.22, which ended the ability to run the client in different async contexts.